The `aws:SourceArn` condition has to remain on both service principal statements of a KMS key policy for customer-managed encryption keys (CMEK) on Claude Platform on AWS. All organizations on the platform share `aws-external-anthropic.amazonaws.com`, and this condition confines that principal to workspaces in your organization's AWS account:

```json
"ArnLike": {
  "aws:SourceArn": "arn:aws:aws-external-anthropic:*:<AWS_ACCOUNT_ID>:workspace/*"
}
```

Don't add `aws:SourceAccount`, since Anthropic's calls to your key send only the source ARN. Don't use IP-based restrictions either.